`join-keys.md` is a reference file of the `data-consolidate` skill in the Claude for Manufacturing plugin, found at `plugins/claude-for-manufacturing/skills/data-consolidate/reference/join-keys.md` in the GitHub repository anthropics/claude-plugins-official. Titled "Join keys and the normalization ladder," it opens with the instruction "Load this before joining anything." Its premise is that a plant does not have one database. A plant instead runs five to eight systems, bought at different times by different departments, and one physical thing carries a different identifier in each of them.